Telling an agent to keep going with a plain text message resets its allowance, though older history still weighs on the count. The message below contains no `tool_result` blocks, so the Claude API treats it as the start of a new agentic turn with a new budget:

```json
{ "role": "user", "content": "Continue." }
```

Today, whatever earlier turns left in the context is still counted by the countdown. This is the new-turn rule of task budgets (beta, `task-budgets-2026-03-13`), and it often comes up after a turn has ended on an exhausted budget.